**`settings.reply_mode` is null on my Slack workspace in Terraform. I assume `include_inherited = true` will fill it in from the organization's defaults?**

It won't. In the Anthropic Terraform provider's `anthropic_beta_claude_tag_slack_workspace` data source, `settings.reply_mode` is always null on a workspace. The setting describes how Claude takes part in a channel. Only a channel stores a reply mode, and no settings level passes one on, so a workspace has none to store or inherit.

The schema still lists the four nested attributes of `settings.reply_mode`: `always_awake`, `automatic`, `mention_only` and `thread`.